An engineer writing an internal architecture-review script needs a known-good first call to Claude Sonnet 5.6 before porting the rest of her code. This Messages API request in the Python SDK follows the model's request rules:

```python
client = anthropic.Anthropic()

response = client.messages.create(
    model="claude-sonnet-5-6",
    max_tokens=4096,
    messages=[
        {
            "role": "user",
            "content": "Analyze the trade-offs between microservices and monolithic architectures",
        }
    ],
    output_config={"effort": "medium"},
)

print(f"Stop reason: {response.stop_reason}")
for block in response.content:
    if block.type == "text":
        print(block.text)
```

It sends no sampling parameters and no prefilled assistant turn, and it omits `thinking`. It sets effort, the parameter that controls how much Claude Sonnet 5.6 thinks, to `medium`. The code prints `response.stop_reason`, then walks through `response.content` and prints `block.text` only for blocks whose type is `"text"`. That check matters because a Claude Sonnet 5.6 response can begin with thinking blocks.